Editors of a cycling-gear review site can't tell where their research helper's claims come from. It also receives vague, multi-part assignments such as "everything about tires and brakes."

In the research pattern for Claude Managed Agents multiagent sessions (beta), two text fields on the worker agent handle these problems. The `description` says what the worker is and how to brief it: fast, low-cost, read-only, and given one well-scoped question. The narrow `system` prompt tells the worker to answer exactly that question and report concise findings, with a source URL or file path for every claim.

```python
worker = client.beta.agents.create(
    name="Web researcher",
    description="Fast, low-cost, read-only researcher. Give it one well-scoped question; it searches, reads, and reports findings with sources.",
    model="claude-haiku-5-5",
    system="Answer exactly the question you are given. Search and read as much as you need, then report concise findings with a source URL or file path for every claim.",
    tools=[{"type": "agent_toolset_20260401",
            "default_config": {"enabled": False, "permission_policy": {"type": "auto"}},
            "configs": [{"name": n, "enabled": True} for n in ("read", "glob", "grep", "web_fetch", "web_search")]}],
)
```

Only the worker's report returns to the coordinating agent, so the sources need to be in that report. The Python SDK sets the `managed-agents-2026-04-01` beta header automatically.